The read endpoints of the Rate Limits API can be called on Claude Models on Google Cloud (Anthropic managed). Two things change compared with a direct call. The platform's base URL replaces `https://api.anthropic.com`, and the platform's credentials replace the Admin API key. This support is stated for the endpoints that read limits, so it covers looking up configured values.